**Lecture notes: more cases or more repetitions?**

A pass/fail eval of a Claude-powered app produces a pass rate, and that rate is an estimate with noise around it. For a binary pass rate, the half-width of the 95% confidence interval is roughly `1/sqrt(n·reps)`. Here n counts the test cases and reps counts how many times each prompt is run. In Python:

```python
from math import sqrt

def half_width_points(n, reps):
    return 100 / sqrt(n * reps)

half_width_points(25, 2)   # about 14
half_width_points(50, 2)   # about 10
```

Twenty-five test cases at 2 reps leave about ±14 points, and doubling the cases to 50 brings that to about ±10. The approximation depends on the product of the two values, so raising either one narrows the interval. Run the calculation for your own set to learn what it can resolve.

Reps help because the model answers the same prompt differently on different runs. They pay off most when cases are scarce or the budget has slack. They do nothing for randomness that is not redrawn: when one generated artifact is built once and shared by all reps, its build variance survives however many reps are added.

Noise also governs a check made during hill-climbing, the practice of improving an app round by round against a fixed eval. The cases are divided into train, whose transcripts are read to propose changes, and test, which stays unread. As soon as the unmodified app has been scored (the baseline), compare the two means. A gap larger than noise requires a new draw before round 1. The split that you settle on then stays unchanged.